Bill Pieroni, DXC's Global AI, Strategy & Growth Executive, described pre-injury average weekly earnings as "the number the whole claim rides on" in workers' compensation. This figure sets what an injured worker is paid while recovering. In Anthropic's DXC customer story, Pieroni said: "It drives every weekly payment that follows. It's highly regulated and it's unforgiving." The story adds that projects tend to fall months behind while trying to get the calculation right.